Suppose a user asks Claude to "calculate the square root of 3 using JavaScript." Running that calculation takes a function that executes code, and the decision to use such a function comes from Claude. In Model Context Protocol (MCP) terms, the function is a tool, here a JavaScript execution tool, and the scenario shows why tools are called model-controlled.